**Q: I teach history and I'm curious where the line sits. What is Claude allowed to change between tiers in `k12-lesson-differentiation`, and what has to stay put?**

Rule R6 of the skill's social studies reference, in Anthropic's `k12-teacher-skills` repository, gives two lists. Four things may vary across the below, at and above tiers: the reading complexity of the text provided, the scaffolds on the worksheet, optional supports the teacher provides during conferring, and the extension or reflection prompt. Three things should not vary: the essential question being investigated, the historical, geographic or civic phenomenon under study, and the type of disciplinary thinking required. On that last point the rule is explicit that the thinking type must not be downgraded for below-level students.